**What does the prospect skill in the Common Room plugin do, and how do I get Claude to use it?**

The prospect skill builds targeted account or contact lists with Common Room's Prospector, then saves the ones that fit to Common Room and to a segment. It is part of the partner-built Common Room plugin in Anthropic's GitHub repository anthropics/knowledge-work-plugins, at `partner-built/common-room/skills/prospect/SKILL.md`.

Its description lists the requests that trigger it, among them "build a prospect list", "show me companies hiring [role]", "qualify this attendee list", "score these domains" and "which of these leads fit our ICP", where ICP refers to who the user's company sells to. The description also covers any other list-building request, so the exact phrasing is not required.